**Recovering from a trace link that points at the wrong workspace**

Suppose a script hardcodes `default` as the workspace in its Anthropic Console trace links, while its API key belongs to another workspace. Claude Managed Agents sessions created with that key will not open from those links, and no automatic redirect corrects the address. The user lands on a page reading "Session not found". To find the session from there, the user must click the button labeled **Search workspaces**.